A hiring manager onboarding three new support writers wants to describe the company's character the way one would describe a colleague. The Brand Personality section in the guideline template of Tribe AI's Brand Voice plugin for Claude Cowork is written in those terms. It records three things. The first is an archetype, a short label for the brand's character; the template's example is "The Expert Friend", described as technically deep but never condescending. The second is a brief personality sketch under the heading "If our brand were a person". The third is a list of the core values expressed in voice. "The Expert Friend" is only an example, and the actual entry for her company is filled from the sources that were discovered and analyzed.